**Once a human reviewer decides a case, the agent's own recommendation is overwritten and lost, right?**

No. In the Claude Cookbook's MongoDB Atlas fraud-review example for Claude Managed Agents, a human-reviewed case gets an `escalated_to_human` event in the append-only `audit_events` collection. Its `event_data` stores both values: the agent's `recommended_decision` and the reviewer's `human_decision`. In the example case, `txn-review-struct`, both were `reject`, the event had `severity=warning`, and the decision record showed `reviewed_by=human`. Because both values are kept, you can find overrides by comparing them. In this Python code, `audits` is the list of audit events read back for the run:

```python
overrides = [
    a
    for a in audits
    if a["event_type"] == "escalated_to_human"
    and a["event_data"].get("human_decision") != a["event_data"].get("recommended_decision")
]
```